**Two notices to receiver owners, and why they differ**

Operators of self-hosted Claude Managed Agents publish the public keys that verify agent identity tokens. When the signing key changes, the receivers have to get the new key set. Receivers are the MCP servers and gateways that check tokens. If you use workload authorization grants, count each authorization server as well, along with the client registration for each `client_id` setting. Every authorization server's administrator gets a copy of each key set that you publish.

**Notice for a planned change**

> We have published a new key next to the current one. Tell us when your receiver has it. Our servers won't sign with the new key until every receiver does.

On your side, the old key stays published until its tokens expire. The setting involved is `published_key_files`.

**Notice for a leak**

> Our signing key has leaked. The published set now contains only a new key. Your receiver accepts the leaked key until it has this set, so fetch or paste it now. Confirm that every instance has dropped the leaked key, and then revoke each session or credential issued for our tokens.

On your side, act right away:

1. Publish the set that holds only the new key.
2. Clear the cache of your web host.
3. Restart every server with the new key, keeping the leaked one out of `published_key_files`.
4. Check each server's log for the new key's ID under `signing_key_id`.

The planned change keeps both keys published for a period, and the servers wait for the receivers. A leak has no overlap and no waiting, and it adds confirmation and revocation work for each owner.